**Using an existing proxy to restrict Claude accounts**

A team on Zscaler ZIA uses Cloud App Control policies, Netskope customers write Header Insertion rules, and Palo Alto Prisma Access relies on SaaS App Management. Cloudflare Zero Trust / Gateway adds custom request headers through an HTTP policy, while Cato Networks has a Tenant Restriction policy. Island injects headers in Island Enterprise Browser, Island Extension and Secure Web Gateway. Generic HTTPS proxies qualify too if they can inject headers. Each of these is a supported way to deploy Claude's Tenant Restrictions for Enterprise plans and Console organizations.